**Domain coverage rule for Linked billing homepages**

A Linked billing app's domain is the hostname of its homepage with any leading `www.` dropped. Once proven, that domain stays proven and covers its subdomains along with itself. Coverage doesn't extend sideways: a homepage on `app.example.com` leaves a redirect URI on `auth.example.com` uncovered. A homepage on `example.com` covers both hostnames, and so does `https://www.example.com`, whose domain is also `example.com`. Linked billing is part of Claude Platform OAuth (beta), and organizations with invoiced billing prove no domain.